**Q: Was a less disruptive design considered before MCP's tasks extension settled on server-initiated tasks?**

Yes. SEP-2663, the MCP Tasks Extension (Final, created 2026-04-27), describes an alternative proposal that handled immediate results individually. In it, a server could return a regular result to a task-augmented request if two preconditions held: tasks were supported, and the client supported immediate task results.

That option looked better at the time because it implied no breaking changes on top of the initial tasks specification. SEP-2663 chose the more radical route of unsolicited tasks, where the server decides per request whether to return a task handle, in addition to immediate results. As a Final SEP, it records the accepted design and omits later protocol changes.